A private equity vice president once received a peer benchmarking sheet built for a quick glance when he needed something fit for the committee that approves deals. He wants the purpose settled before anyone builds the next one.

The `/comps` command, which builds a comparable company analysis and ships in Anthropic's anthropics/financial-services repository, puts that step first. It tells Claude to clarify the purpose of the analysis with three questions. "What's the key question?" offers valuation, efficiency or growth comparison. "Who is the audience?" offers IC (investment committee), board or quick reference. The third is "Do you have a preferred format or template?" The vice president can answer valuation and IC, and name his firm's template, before peers are chosen and data is gathered.